Gabriela manages a market-analysis team whose agent looks things up online. She wants to know how many searches and page fetches a session made, and her analyst has been tallying them by hand from the agent's written answers.

The count exists in Claude Managed Agents (beta, `anthropic-beta: managed-agents-2026-04-01`). The session object returned by Create Session (`POST /v1/sessions`) includes `usage.server_tool_use`, the cumulative usage of server-executed tools across all turns. `web_search_requests` is the number of server-executed web search requests, and `web_fetch_requests` is the number of server-executed web fetch requests.

```json
{
  "usage": {
    "server_tool_use": {
      "web_fetch_requests": 0,
      "web_search_requests": 3
    }
  }
}
```

This sample shows three searches and no fetches. `server_tool_use` is absent until server-tool tracking is available for the session, so a missing object does not tell Gabriela that the agent made no requests.